Server-side refusal fallback is the recommended default for any new code that calls `claude-fable-5-2` on the Claude API. It lets a refused request move to a fallback model, `claude-opus-4-8`, where it would otherwise stop. Opting in takes two things sent together on the beta messages call: the `fallbacks` parameter and the beta header `server-side-fallback-2026-07-01`. In the Anthropic PHP SDK that call is `$client->beta->messages->create()`. The recommendation concerns what developers write; the API itself applies no fallback unless the request includes it.